Samir choreographs for a small dance company. When a board member suggests using AI in developing new pieces, he struggles to explain what his work is supposed to do for audiences, dancers or himself, so he cannot say what would be gained or lost.

The Claude Academy course "AI Fluency for Creative Work" offers a tool for that gap in language. The Creative Value Lens is the course's first analytical tool, and it gives creators vocabulary for what their work is for. It arrives in the second lesson, right after the welcome lesson. Samir would use it on his own choreography, since each stage of the course adds a tool that learners apply to their own work. The course's tools together help him determine whether and how to use AI, starting from no AI use.